`client.Beta.Sessions.Resources.List`, in the Anthropic Go SDK, returns the resources attached to a Claude Managed Agents session, such as mounted files. Its arguments are the context, the session ID and an `anthropic.BetaSessionResourceListParams` value, which may be empty. The result holds its entries in the `Data` field, and every entry exposes an `ID` and a `Type`.

```go
listed, err := client.Beta.Sessions.Resources.List(ctx, session.ID, anthropic.BetaSessionResourceListParams{})
if err != nil {
    panic(err)
}
for _, entry := range listed.Data {
    fmt.Println(entry.ID, entry.Type)
}
```